Halfway through building an onboarding portal for a veterinary clinic chain, a developer wants a tab showing which add-ons and outside tools staff have in Claude Enterprise. He searches the Compliance API and finds nothing suitable.

He is looking in the wrong API. Plugins and plugin marketplaces belong to the Admin API's Plugins API. Connectors and members' requests for connectors belong to the Admin API's Connectors API. None of them are Compliance API resources.

His existing credential still works. A Compliance Access Key with the `read:compliance_org_data` scope can call the read endpoints of both APIs directly, provided the Compliance API is on. The Connectors API is in beta for Claude Enterprise organizations, isn't available to organizations with HIPAA readiness enabled, and needs a beta header on every request:

```http
GET /v1/organizations/connectors
anthropic-beta: ce-connectors-2026-09-16
```